**Being redirected to another provider when logging in to the Claude Console**

If an attempt to log in to the Claude Console sends you to your organization's sign-in provider, that is expected behavior for certain members. It happens when you belong to an organization that has configured this kind of login for the Console, so the redirect also indicates that your organization uses it. The feature responsible is single sign-on, abbreviated SSO.